The Clio plugin for Claude, which supports legal research in Clio Library and citation checking, provides a set of named tools. Those whose names concern research and citations include:

- `start_research`
- `search_legal_documents`
- `get_legal_document`
- `search_courts`
- `match_authority`
- `get_authority_match`
- `show_cited_authorities`

Features and jurisdictions available through the plugin depend on the user's plan.